**Beta user profiles in Anthropic Go SDK 2.19.0**

The beta user profiles resource changed shape in version 2.19.0 of the Anthropic Go SDK (2026-12-07). It stopped sending a beta value by default, and its fields became the same as those of the generally available resource, plus `policy_attestations`. The enrollment URL method stayed. New in the release were eligibility list methods (list, retrieve and download), `programs`, `enforcement_status`, `enforcement_actions`, and a filter on enforcement status when listing.